A weather alerts startup is about to run a Terraform file it got from the Claude Console, and the newest engineer wants a checklist before touching it.

The file builds Amazon S3 customer-owned storage for Enterprise Frontier Safeguards (EFS, in beta), the bucket that keeps a workspace's Sealed Safety Data. It needs Terraform 1.5 or later and version 5 or 6 of the AWS provider. It goes in an empty folder, because Terraform loads every `.tf` file it finds there, and it isn't to be edited. The account check comes first:

```bash
aws sts get-caller-identity
```

Once that shows the bucket's AWS account, he runs the **Connect storage** dialog's prefilled commands from the folder. He reads the plan before typing `yes`, on this apply and every later one. If the first plan lists anything to destroy, he stops.